Should the pipeline poll time windows or follow a cursor? How will its events line up with those already in the security information and event management (SIEM) system? Where do long-term copies of activity and content get stored? The endpoints answer none of these questions, because each is a design choice made separately from them. The first concerns how the Activity Feed is consumed, through window polling or cursor-driven reads. Together, the three answers define the design of a production integration with Anthropic's Compliance API.